Adding four performance columns to a position table would widen it past readability, so IRR, TVPI, DPI and RVPI go in a second table with a row for every fund. Its heading line tells the reader that the platform calculated the numbers, that they stand as of the report date, and whether they are gross or net. If every fund lacks all four, no second table appears; the four are instead named beneath the position table for each fund, marked "not available" or "— pending [source]" with the platform's reason. This layout belongs to alts-brief, a skill in Anthropic's Claude for Financial Advisors plugin.